**What "Not compared, not reported by the server" means in the MCP Inspector**

The label "Not compared, not reported by the server" appears beside Server Card fields when a modern MCP server leaves out `serverInfo`, which it may do. With no live value to check against, the MCP Inspector web client leaves those fields ungraded. When `serverInfo` is present, the card's `name`, `version`, `title`, `websiteUrl`, `description` and `icons` are each compared with it. A Server Card is a remote server's published JSON description, and this check is the **Server info** comparison in the **Server Card** section of **Connection Info**, available since Inspector 2.21.0.